Staff turnover ends some Claude API credentials and leaves others untouched. A personal key stops working when its owner leaves the organization or is removed from it. One older key type has no owner at all and stays valid after its creators are gone, working in the workspace where it was made until that workspace is archived. That type is the legacy workspace key on Claude Platform. Replacing it gives an integration better security and better observability.